Setup code that swaps the HTTP client at creation time carries over between most Anthropic SDK languages with only a change of name, for example from `HttpClient` in C# to `requestOptions: ['transporter' => $httpClient]` in PHP. It doesn't carry over to Ruby, where the HTTP client used for Claude requests can't be replaced this way. What a Ruby developer can pass when building the client is an option named `proxy`, accepted by the constructor `Anthropic::Client.new`.